Before running her archive-sorting agent, Greta, a museum technician, began copying the name of every tool her file server offers into the agent's permission list, one line at a time. She wants the agent to be able to use all of them and would rather not maintain the list.

The Claude Agent SDK accepts a wildcard for this. Tools from a Model Context Protocol (MCP) server, a component that connects an agent to external tools, can be permitted together with one entry of the form `mcp__<server-name>__*`. The entry goes in `allowedTools` in TypeScript or `allowed_tools` in Python. Greta's server is configured under the name `filesystem`, so in her Python `ClaudeAgentOptions` she writes:

```python
allowed_tools=["mcp__filesystem__*"]
```

A server configured as `claude-code-docs` would take `mcp__claude-code-docs__*` in the same way. Each such entry permits every tool from that one server.